**Q: What is an agent eval, concretely, and who does the grading?**

Anthropic's July 22, 2026 article on Outtake's Recon Agent, an autonomous cyber investigator built on Claude, describes an eval as a structured, graded, automatable version of a reflection. A reflection here is the manual review a person does after an agent run, reading through what the agent did and judging it. The first step is to codify what good looks like into a repeatable check. Once that exists, the grader can be another agent: it sits in the judge's seat, reads the 30-minute transcript that a human would otherwise have to work through, and scores the run.